An architect at a manufacturer has forty requests from departments that want Claude to "know how we do things." She needs a way to choose among them and a process that carries each choice from idea to retirement.

Agent Skills, directories holding a `SKILL.md` file and bundled resources, have a six-step enterprise lifecycle:

1. Plan
2. Create and review
3. Test
4. Deploy
5. Monitor
6. Iterate or deprecate

Her pile of requests belongs to the first step. Planning identifies workflows that are repetitive, are error-prone, or require specialized knowledge. Those workflows are then mapped to organizational roles, and she determines which are candidates for Skills.

A daily shift report is repetitive, part-number entry is error-prone, and machine calibration notes need specialized knowledge. She can map all three to the roles that perform them and decide which move on to creation and review.